# Troubleshooting: Claude Code denied a tool call in dontAsk mode

**Symptom:** A Claude Code session in `dontAsk` mode refuses a call and never prompts.

**Cause:** The mode turns every would-be permission prompt into a denial. Identify the case below.

**The call was never pre-approved.** What runs is anything Manual mode lets through without approval, such as read-only Bash commands and file reads within the working directories, plus most calls that a `permissions.allow` rule or `PreToolUse` hook approves. Add a rule if the call belongs in the job.

**The call needs a person's answer.** These are denied where a prompt would have appeared:

- Calls matching one of your explicit `ask` rules.
- The built-in `AskUserQuestion` tool, even when an allow rule matches it.
- Connector tools that your organization set to `ask`, in sessions where that setting reaches Claude Code.
- MCP tools marked `_meta["anthropic/requiresUserInteraction"]`, because the mode can't collect the answer their approval card needs.

**No rule or hook can approve the call.** Neither an allow rule nor a `PreToolUse` hook unlocks these:

- Recognized `rm` and `rmdir` critical-path removals, such as `rm -rf /` and `rm -rf ~`.
- Reads from a network path.
- Subscriptions to MCP events.
- The first file transfer from your computer to each supporting connector other than Google Drive, Gmail, and Microsoft 365.

**Opposite symptom: a call ran that you expected to be denied.** Look at installed mods. A mod can approve some calls that would have prompted, and you shouldn't count on `dontAsk` to stop a tool call that the mod makes itself.